**Is Bling MCP meant for developers as well as shop owners? I build tooling for a merchant rather than selling anything myself.**

Yes, developers are one of the named audiences. The Claude marketplace listing for Bling MCP, the Model Context Protocol connector that links a Bling ERP account to Claude, names three groups that it is for: e-commerce sellers, multi-channel merchants and developers. What they have in common, in the listing's description, is that they rely on Claude to manage, analyze and automate their daily business operations. A developer working on a merchant's operations fits that description alongside the sellers and merchants themselves.